**Which CA replacement procedure applies to my Claude Enterprise MCP tunnel?**

*I inherited an MCP tunnel install and need to swap its certificate authority. There seem to be several procedures. How do I tell which one is mine?*

Look at what was supplied at deployment, which your configuration reveals:

| Supplied | Helm values | Docker Compose `setup` service | What you replace |
| --- | --- | --- | --- |
| No certificate | Neither `caSecret` nor `serverCertSecret` | `--register-ca` | The CA that setup created |
| A CA and its key | `caSecret` | `--ca-dir` | Your own CA |
| A server certificate | `serverCertSecret` | None | The CA of your server certificate |

Each row has its own procedure. The steps for a setup-created certificate authority (CA) apply only when you supplied no certificate. Installs made with `kubectl apply` or Kustomize always belong in the last row.